Ingrid, a Mac fleet administrator at a newspaper, deployed a device profile for Claude Code. Yet `/status` shows the older JSON file as the policy in use, even though profiles are supposed to outrank files.

Under the default `managedSourcesBehavior` value, `"first-wins"`, Claude Code first checks the highest-ranked managed source that delivers a policy key. A policy key is any settings key except `wslInheritsWindowsSettings` and `managedSourcesBehavior`. Rank alone doesn't settle the choice, though. Claude Code can select a lower-ranked source in these cases:

- The higher source's policy keys are all invalid or set to `{}`.
- Server-managed settings, the remote policy delivered from claude.ai, contain only keys Claude Code doesn't recognize.

Ingrid should inspect her profile for invalid values and empty blocks. If it holds nothing else, that explains why Claude Code selected `managed-settings.json`.